**Q: Third rewrite of the same prompt sentence, and my Claude app's eval score barely moves. Keep going?**

Consider pulling a different lever for a round. In eval hill-climbing, where you repeatedly change a Claude-powered app and rerun a fixed eval, the prompt wording is only one thing you can change. A tool description or an API parameter is also a legitimate candidate.

Trying one of those instead of another version of the same sentence can be worth a full round, especially early in the loop, because it explores where the headroom is, meaning where score is still available to gain. If a subagent analyzes your failures and proposes the changes, tell it explicitly that it may suggest a different lever entirely.